**Q: Not one of our Safety Cases API requests to read flagged messages succeeds. All 404. Is there something on Anthropic's side that could cause this?**

There can be, but do your own checks first. Compare your requests with the limits on message reads, then retry later. On Claude Platform, also confirm that you are sending an access token for flagged messages, because a Developer API key produces this same error.

If the 404s continue, contact your Anthropic account team and ask about two possible causes. One is that Anthropic hasn't turned on message reads for your organization. The other is that your organization no longer has Anthropic's approval to turn off Anthropic Human Review.